Lena, a contractor converting a client's Anthropic workspace settings into Terraform, sees that the API describes "all regions allowed for inference" with a single word, while the Terraform argument expects a list. She wonders how to write it, and whether deleting the line would reset it.

In the `anthropic_beta_workspace` resource of the Anthropic Terraform provider, `data_residency.allowed_inference_geos` lists the permitted inference geo values. If omitted, it defaults to 'unrestricted', which allows all geos; otherwise it takes a list of specific geos. The argument's type is List of String, so the API value "unrestricted" is written as the one-element list `["unrestricted"]`:

```terraform
data_residency = {
  allowed_inference_geos = ["unrestricted"]
}
```

Deleting the line does not reset anything. Removing the argument from the configuration keeps the current value, so Lena must write `["unrestricted"]` explicitly to undo an earlier restriction.